A head of customer care at a retailer has staff answering customers on several channels. She wants software that helps her people and also handles some cases itself, without splitting the work into two separate operations. Assembled, a support operations platform, offers a product built for that arrangement. Assembled Assist is an omnichannel AI agent and copilot: it works across support channels, acts as an agent on cases, and assists human staff. Assembled relies on Claude for Assist, and the platform coordinates human agents in partnership with AI agents. If she wants to know who else uses it, Anthropic's case study of Assembled names Brooks, Warner Brothers, Robinhood and Stripe among the companies that use the platform to deliver support at scale.